`stop_reason: "refusal"` is a value that Claude API responses can carry from Claude Fable 5, Claude Fable 5.1 and Claude Fable 5.2. Claude Mythos 5.1 can return it as well, since that model runs safeguards that depend on the access program. Code calling any of these four models needs a path for it. Claude Mythos 5 stands apart: no safety classifiers ran on it, and this stop reason does not occur there.